**I changed our organization default model in the claude.ai admin console an hour ago. Open Claude Code sessions haven't moved, and one user says their saved model vanished. Normal?**

Both are normal. Claude Code reads the organization default once, at startup, so sessions that were already open keep going and the new default takes effect on the next launch.

As for the saved model: when the organization default isn't configured to override user selection, the first interactive launch after the default changes can remove the `model` key from that person's user settings so the new default applies. The clearing happens once. Organization default models are a Claude Enterprise feature and require Claude Code v2.1.196 or later.